An aquarium's exhibit-sign writer runs around the clock on Kubernetes, and its developer wants each pod to carry proof of identity for Anthropic that never goes stale and needs no renewal script. Kubernetes supplies this through a projected service account token, the JWT used by Workload Identity Federation (WIF) on the Claude API. Declare it as a `projected` volume:

```yaml
volumes:
  - name: anthropic-token
    projected:
      sources:
        - serviceAccountToken:
            audience: https://api.anthropic.com
            expirationSeconds: 600
            path: token
```

The projection places a fresh JWT at the mount path and swaps it out ahead of `expirationSeconds`. Choose the audience and lifetime to agree with what the federation rule expects; the rule is the Anthropic-side resource that matches the token's subject and audience and maps it to an Anthropic service account.